To interpret a dollar figure in a model benchmark, a developer needs the token rates behind it. Rates of $2 USD for each million tokens of input and $10 USD for each million tokens of output are the ones Anthropic applied to Claude Sonnet 5 when costing its benchmark runs for the Claude Platform guide on balancing cost and intelligence.